`web_fetch` in self-hosted Claude Managed Agents retrieves only URLs that come from certain sources. When it declines an address with the error `url_not_in_prior_context`, have your client application include that URL in a user message. A fetch can still fail afterward if the page redirects to a different site. In that case, find the address where the redirect ends and send that final URL in place of the original one.